While reading a cloud platform client in anthropics/anthropic-sdk-rust, a new contributor notices that the request leaves in a different arrangement from the one the caller built. He suspects that the SDK is tampering with it.

The Claude SDKs' shared rules in the repository's CLAUDE.md treat this as protocol translation for the platform. Moving `model` into the URL, and `anthropic_version` and `anthropic_beta` into the body, is mapping, not rewriting the request.

The rules add a point for anyone who edits this code. The platform clients each resolve credentials and translate requests, so they are copies of one another. The file says that a fix to one copy goes to the others in the same PR. If the contributor corrects the translation in one platform client, he carries the fix to the other platform clients as well.